**Q: If I remember correctly, the job-post-builder interview guide calls for four to six questions per competency plus a few follow-ups. Did I get that right?**

Yes. In the interview guide recommended by the job-post-builder skill of Anthropic's small-business plugin, the Competency Question Bank includes 4–6 behavioral questions and 2–3 follow-up probes for each competency. Behavioral questions are the "Tell me about a time..." kind, and probes are short prompts for going deeper into an answer.

Every competency opens with its name as a heading and a one-sentence description of what good looks like, in this format:

```markdown
#### [Competency Name]
*What we're evaluating:* [1-sentence description of what good looks like]
```

The questions and probes come below that.